**The web search tool and the web fetch tool**

The web search tool is a server tool on Claude Platform that lets Claude search the web for current information. The web fetch tool, also a server tool, gets the full content of web pages and PDF documents at given URLs. Each offers dynamic filtering, in which Claude writes and runs code that filters the search results or fetched content before they reach the context window. Web domain restrictions are lists of allowed or blocked domains that control which sites both tools can reach.